"Can Anthropic just unlock it from their side?" a manager asks the developer of an elevator-maintenance log assistant. Google Cloud KMS, where the company keeps its encryption key, has been unreachable since morning, and Claude requests are failing.

Anthropic can't. The assistant's Claude Platform workspace is set up with a customer-managed key (CMEK), meaning that the customer holds the key in its own key management service. If that service is unreachable, requests can go on succeeding for up to an hour. Once the key stops working, Anthropic is unable to decrypt anything the key protects until the service can be reached again. Data that was already stored stays unchanged meanwhile.

The developer's task is to restore access to the key management service. Customer-managed keys are obtained through Enterprise Frontier Safeguards (a beta) or Enterprise Data Controls.